**We benchmarked effort levels on Claude Sonnet 5.5 not long ago. Can those results stand in for Claude Sonnet 5.6 so we skip a test round?**

They can't, for two reasons. Effort levels (the `output_config.effort` values that control token spending) are calibrated differently on Claude Sonnet 5.6 than on Claude Sonnet 5.5. The default changed too: Claude Sonnet 5.6 defaults to `medium` in the Messages API, one level below the `high` default of earlier Sonnet models that support effort.

Set `medium` explicitly, then test other levels on your own tasks.

If the new results show that different turns want different levels, you needn't settle on a single one. On platforms that support it, per-message effort changes the Claude Sonnet 5.6 level mid-conversation and keeps the prompt cache.